The chat integration that Dmitri's team built works on a developer's machine through a tunnel. Now Dmitri, the systems administrator at a regional hotel group, has to move it onto the company's real servers and wants to know which settings need his attention.

The Zoom plugin's `build-zoom-team-chat-app` skill, found in Anthropic's `knowledge-work-plugins` GitHub repository, treats the two stages separately. It uses ngrok for local development, and for production deployment of a Zoom Team Chat integration it points to its Deployment Guide at `concepts/deployment.md`. That guide covers three topics:

- Nginx reverse proxy setup
- Base path configuration
- OAuth redirect URI setup

Dmitri opens `concepts/deployment.md` in the skill's folder, `partner-built/zoom-plugin/skills/team-chat/`, and works through the Nginx proxy, the base path and the redirect URI there.